`ResultsStreaming` is the method in the Anthropic C# SDK that returns the results of a batch created with the Claude Message Batches API. It lives on `client.Messages.Batches` and takes the batch's ID as its argument. The SDK has no method called `Results` on that object, so the longer name is the one to write.

```csharp
await foreach (var item in client.Messages.Batches.ResultsStreaming(batch.ID))
{
    Console.WriteLine(item.CustomID);
}
```